Adding `claims.email` to an Anthropic federation rule that already has `claims.sub` doubles the identity check on a Google-signed token. Under Workload Identity Federation (WIF) for the Claude API, the token must then match both the readable service account address and the stable numeric ID. The workload should ask the metadata server for the token with `format=full`, which makes the token carry the `email` claim.

```json
"claims": {
  "sub": "104892101234567890123",
  "email": "inference-worker@my-project.iam.gserviceaccount.com"
}
```